Staffing is on the agenda at a dating-profile writing service: if patterns of abuse turn up in the traffic sent to Claude, does someone in-house have to look, or does Anthropic handle it?

On Claude Platform, automated safety monitoring does the detection. These automated systems look for patterns of misuse across many requests, and no person sees content at that step. The workspace's setup decides who reviews the findings.

With Enterprise Frontier Safeguards (EFS, in beta), the systems analyze data stored in the company's cloud account, the company's own team reviews findings, and Anthropic Human Review is always off. On Anthropic-managed storage (storage that Anthropic runs) with Anthropic Human Review on, a small, specialized team at Anthropic can review what the monitoring finds.

The service is adopting EFS, so the engineering lead assigns in-house reviewers.